When Claude runs `mkdir`, `touch`, `rm`, `rmdir`, `mv`, `cp`, or `sed` in the working directory and no prompt appears, or when its Edit, Write, and NotebookEdit calls go straight through, that matches the Claude Agent SDK's `acceptEdits` permission mode. To get the same treatment for a folder elsewhere on disk, add that folder to the session: TypeScript apps use `additionalDirectories`, and Python apps use `add_dirs`. Paths beyond the working directory and those added folders aren't auto-approved.